Omar, a backend developer, wanted Claude to look up current information online and to hit a test endpoint from the shell. He also needed a quick way to stop it mid-run and a place to check his account details.

Two Claude Code releases answer this. Version 0.2.70 made network commands like `curl` available for Claude to use and let Claude run multiple web queries in parallel. It also made a single press of ESC immediately interrupt Claude in Auto-accept mode, which gives Omar his fast stop. The later version 0.2.105 gave Claude the ability to search the web and moved system and account status to a slash command:

```
/status
```